**Cloud sessions and session-scoped allow rules**

Cloud sessions in Claude Code can lose their session-scoped allow rules when they move to a new worker. Claude Code 2.1.319 (November 6, 2026) changed them to drop those allow rules at the move when the session's deny and ask rules can't all be kept. As a result, the user may be asked for permission again for something already allowed in that session.